`https://claude.ai/directory/connectors/SLUG` is the pattern for a connector's listing URL in Claude's Connectors Directory. `SLUG` is a placeholder for the slug of your own listing. The URL serves as the link target of a **Connect to Claude** button inside your product. Products that use signing in with Claude (beta on Claude Platform) show that button after sign-in, since logging in to a product doesn't add its connector to Claude.